**Seeing changes across several repositories**

Mei works on a mobile app and its backend, which live in separate repositories. She starts Claude Code in the app repository and brings in the backend with `/add-dir`. To check what Claude changed on both sides, she has been switching to a second terminal and inspecting each repository separately.

The `/diff` command covers this case. Claude Code 2.1.352 (December 17, 2026) added tabs to `/diff` for a session's repositories, such as one added with `/add-dir`. Mei runs `/diff` and moves between the app tab and the backend tab.

That release also added `/diff` support for sessions started in a folder that holds several repositories, so she could launch Claude Code from the parent folder containing both projects. Running `claude --version` shows which version she has installed.